A developer who needs to send far more requests to Claude than usual may not want that volume to eat into the rate limits on standard API calls. Anthropic addresses this with higher rate limits for batched work that leave the standard limits unaffected. It lists this benefit, under the label "enhanced throughput," among the advantages of the Message Batches API.